**Q: My org is managed in Anthropic's Enterprise Admin Console, and I have my own `ANTHROPIC_BASE_URL` set. How can I see what Claude Code is doing with it? Also, do managed hooks receive the org's base URL?**

Run `/status`. Claude Code 2.1.336 added rows there for organizations managed in the Enterprise Admin Console. They show the AWS profile the organization chose and how the organization's sign-in relates to your own `ANTHROPIC_BASE_URL`.

As for hooks, version 2.1.336 changed managed hooks, managed MCP servers and credential helpers so that they no longer get an `ANTHROPIC_BASE_URL` set by an Enterprise Admin Console organization. That change concerns the value the organization sets.